**How to start running parallel Claude Code sessions**

A parallel session is a second (or third) full Claude Code instance working on its own task. Anthropic's AI-native SDLC playbook, written by Louis Claxton and published August 21, 2026, lays out how one engineer can set several of them running.

**1. Divide the work by file.** Take the plan produced in plan mode and look for places where the work is independent. Only tasks that touch different files should run side by side. When two tasks share files, give them to a single session and run them one after another.

**2. Give each task a worktree.** A worktree is a separate git checkout on its own branch, and it stops sessions colliding on files. Open one terminal per task:

```
claude --worktree feature-auth
```

```
claude --worktree fix-rate-limit
```

**3. Start small.** The playbook calls two or three sessions a sensible starting point. The practical ceiling is the number of streams that one person can review properly, so add another session only while review is keeping up.

**4. Move recurring jobs into subagents.** A subagent is a scoped helper that runs inside one session with its own context window and tool limits. Define each in a markdown file under `.claude/agents/`, giving it a name, a description of when to use it, and the tools it may touch. Check those files into git so that the whole team works from the same definitions.

The two mechanisms do different jobs. Parallel sessions raise how many tasks an engineer has in flight, while subagents keep each session focused on its own task.